An API key issued by an organization under Anthropic's Commercial Terms of Service is the route by which Claude Code gains zero data retention under the legacy arrangement. Access through a consumer Claude plan does not qualify, and neither does access through Claude Enterprise, which has its own separate offering. Even on the qualifying route, turning on metrics logging means productivity data, usage statistics for example, is exempted and may be kept. The arrangement in question is Legacy ZDR.